Ana, a Model Context Protocol (MCP) maintainer, has agreed to champion a contributor's proposal. She moved it into formal review by editing the file, yet on GitHub the pull request is still tagged as a draft, and a reviewer asks which one to believe.

SEP-1850, the MCP process proposal created 2025-11-20 (now Final and kept as a historical record), settles it. The markdown file is the canonical record of a SEP, MCP's name for a proposal, since it is versioned with the proposal itself. Ana, as sponsor, must also apply pull request labels that match the status: `draft`, `in-review`, `accepted`, `final` and so on. The label and the file's `Status` field should stay in sync.

She tells the reviewer that In-Review in the file is correct, swaps the `draft` label for `in-review`, and announces the change in a pull request comment.